An engineer at a language-tutoring startup has two chores waiting on a Google Kubernetes Engine (GKE) 1.35 cluster. One is installing a newer release of self-hosted Claude Managed Agents. The other is adapting to the API change that GKE's upgrades bring. She wonders whether to do both in one evening.

The API change is the replacement of the Agent Sandbox add-on's `v1alpha1` API with `v1beta1`, and the order of the two chores depends on the GKE version. On any version before 1.36.3-gke.1767000, she finishes the Managed Agents release upgrade first. She moves to `v1beta1` only once she's sure that she'll keep the new release.

The waiting period matters for rollback. The move starts by upgrading the cluster to 1.36.3-gke.1767000 or a later 1.36 version. GKE can't return to 1.35, and 1.35 is needed to roll back to release 0.16.0 or earlier.